**I'm making a pre-publish checklist for our Linked billing app: add a DNS record, fill in a homepage, move redirect URIs onto that domain, configure client auth. Anthropic invoices us for API usage. Is anything unnecessary?**

Three of the four items can go. With invoiced billing, your organization proves no domain, so there's no DNS record to add. The app can be published without a homepage. The rule for redirect URIs, which ties them to the homepage's domain or to domains your organization has proven, doesn't apply either.

Keep the last item. Client authentication has to be set up before you publish, invoiced or not.

These exemptions in Linked billing, a beta Claude Platform OAuth feature, hold only for invoiced organizations. An organization on prepaid credits still follows the domain rules.